**Questions and answers: activity types in Anthropic's Compliance API**

*How many activity types does `ActivityListResponse` cover?*

It covers 714. `ActivityListResponse` is the response type documented for the activities endpoint of Anthropic's Compliance API, and it is defined as a union, meaning a choice among alternative types. The summary line of the definition names three alternatives and counts the rest, so the total comes from a short sum: 3 + 711 = 714.

*Which types are named in that summary line?*

In order, they are `AbuseDecisionReceived`, `AccountDeleted` and `AccountMigrationCompleted`. After them comes the phrase "or 711 more".

*Is 711 the total number of types?*

No. The figure 711 counts only the alternatives beyond the three that are named, and the whole union has 714 members.

*Which request lists the activities?*

A `GET` request to the path `/v1/compliance/activities` lists them. In Anthropic's API reference, the operation carries the name "Query compliance activities."

*Whose activities does the call list?*

The endpoint lists compliance activities for the authenticated tenant, that is, the tenant under which the request is authenticated.

*Where is the endpoint documented?*

Its reference page is titled "Activities" and is at https://platform.claude.com/docs/en/api/compliance/activities. The union type appears there under the heading "Activity List Response."